Claude Enterprise gives admins four controls for managing usage in the unified Claude experience, where chat and Cowork are one Claude: Efficient mode, model entitlements, spend limits, and pooled group budgets. They matter because agentic work can use more tokens than a quick chat, depending on the task, and Claude Enterprise pricing is usage-based.